**How does `ant` know which beta header to send? I never see one in anybody's examples.**

The `beta:` prefix takes care of it. In the Anthropic CLI, agents, sessions, environments, deployments, vaults and memory stores are beta resources, and their commands begin with `beta:`. For those calls `ant` sends the right `anthropic-beta` header automatically:

```sh
ant beta:agents retrieve --agent-id agent_01...
ant beta:sessions:events list --session-id session_01...
```

Neither command needs a header argument, and you shouldn't pass one yourself in normal use. The exception is a deliberate override, which you make with `--beta <header>`. Commands such as `ant models list` and `ant messages create` are written without the prefix.